`session.id`, read from the value that `client.beta().sessions().create(...)` returns in the Anthropic Rust SDK, completes the link to a Claude Managed Agents (beta) session's trace. It fills the last segment of the URL. The earlier `default` segment fits only an API key in the Default workspace; for any other key, the workspace ID goes there instead.

```rust
let session = client.beta().sessions().create(params).await?;
println!("Trace: https://platform.claude.com/workspaces/default/agents/sessions/{}", session.id);
```